**Different files changed, or the same one?**

An agent edits one file under `/mnt/memory/user-preferences/` while another session updates a different memory in the same store. Nothing clashes, because each memory changed in only one place since the previous sync. Had the other session updated or deleted the very memory that the agent was editing, the store and the sandbox would both hold a change to it. That second situation is what Claude Managed Agents self-hosted sandboxes (beta) treat as a conflict.